Minutes after Leah connected HubSpot for the revenue team, someone in the design channel asked Claude about a deal and got an answer. She had assumed only the revenue channel would have it.

This is the default in Claude Tag, where a connector gives Claude its own credential for a tool. When an admin adds a connector from the **Claude's connectors** tab, its first credential goes on the **Slack** row. Leah can see this on the connector's page: under **Assign access**, the **Slack** row holds the credential in its **Access** column, so every workspace and channel has it until an admin restricts it.

To narrow it, she clears the credential from the **Slack** row, uses **Add place** for each workspace or channel that keeps it, and clicks **Save changes**. Connecting from a channel's own page would have limited the credential to that channel from the start.